**How much lead time do I budget after adding a key? Setting up CMEK on Claude Enterprise for the first time and trying not to overpromise.**

Budget up to a day. A customer-managed encryption key (CMEK) added to a Claude Enterprise organization takes effect up to a day after you add it, and data written before that point is encrypted with Anthropic's key.

Warn people about search as well. Content added on the day you add the key might not appear in search results until it's next updated. If you add the key on a Monday, for example, a project file uploaded that Monday might stay missing from search until its next update.